An HTTP 503 on a Claude Tag request through a federated connection can mean that the organization's agents have asked for too many new identity tokens. The allowance is 1,000 at once and 200 a minute after that, counted across all connections and not for each one separately. Requests that need a fresh token are the ones at risk. This new-token limit of Federated agent access reflects current behavior, which may change.